**What's the signal that a Safety Case reply went through? And is the timing the same for file and API?**

Look at the close reason. In Enterprise Frontier Safeguards (beta), Anthropic closes a Safety Case once it reads a valid response, and a close reason of `responded` is your confirmation that the response was received.

Timing depends on the route. If you respond through the Safety Cases API (beta, select platforms), the Safety Case closes at once. If you wrote a response file to your bucket and the Safety Case is still open a day later, treat that as a problem to troubleshoot. Only a valid file counts as a response, so its validity is one thing to check.